**Tools in the Fingerprint connector for Claude**

The Fingerprint connector, which links Claude to Fingerprint's device intelligence platform, provides ten tools. Its Claude marketplace listing gives them in alphabetical order:

```
create_api_key
create_environment
get_api_key
get_current_time
get_event
list_api_keys
list_environments
search_events
update_api_key
update_environment
```

Four of the names refer to API keys, three to environments, two to events and one to the current time. No tool name begins with delete.